Upload metadata reaching an Inference hooks AI security server through beta file checks (Claude Enterprise only) has limits. A value of `application/octet-stream` means neither the bytes nor the caller gave a type; bytes are preferred when readable. A `null` size means Anthropic lacked it when sending, and an integer may be the caller's figure. The name, given by the caller or replaced by the upload route, may be shortened just ahead of its usually preserved extension. These are `media_type`, `size_bytes`, and `file_name` in a file frame's `file` object.